**Choosing a stress-test file in the run1-toml migration**

Anthropic's GitHub repository code-migration-kit-with-claude-code preserves artifacts from the kit's first dogfood run, meaning a trial of the kit on a real codebase. That run migrated the Python library toml 0.10.2 (PyPI, MIT, by uiri and contributors) to TypeScript. The artifacts sit in `examples/run1-toml`, and they are records of the run, not runnable demos.

One of these records, `selection.md`, explains which file of the library was used to stress-test the migration rules. Its heading describes the choice as resting on "criteria, not taste". The file chosen was `encoder.py`, which is 304 lines long.

Part of the case for `encoder.py` was rule coverage. The file exercised amendment A1, the rule concerning the `InlineTableDict` sentinel, at line 227. At the time of selection, A1 was the newest and least-tested rule. The file also exercised 10 of the 20 rows in the run's inventory, and both of the decisions classed as UNKNOWN were among those ten.

The note records rejections as well. `decoder.py`, at 1057 lines, was turned down because it was "too large for a diff the inspector can hold". Three other files, `tz.py`, `ordered.py` and `__init__.py`, failed for the opposite reason: they were "too trivial to indict any rule". `encoder.py` was less than a third the length of `decoder.py` and still covered half of the inventory.